A hobbyist who runs a small board-game shop has heard that programs can hand their tools to a chat assistant. She wants her own chat program that can plug into any of those tool providers, and she does not want one tied to a single service. The Model Context Protocol (MCP) fits this goal. In MCP, a server offers tools, and a client connects to servers to use them. The "Build an MCP client" tutorial in the MCP docs (version 2026-07-28) teaches how to build an LLM-powered chatbot client that connects to MCP servers and can integrate with all of them. Before starting it, she would do well to work through the "Build an MCP Server" tutorial first, because that one shows how clients and servers communicate with each other.